# What a delay does to an MCP proposal's standing

Two kinds of delay have different effects on a Model Context Protocol (MCP) proposal waiting in the SEP review queue. If the sole cause is a full meeting agenda, the date used to break ties in agenda order stays as it was. If the proposal is sent back for substantive revision, that date is replaced at resubmission. The value in question is the readiness date, and older dates are scheduled earlier when review type and roadmap alignment match.